Invoice and service history are added by a ledger and a support desk when Anthropic's Small Business plugin runs `/reactivate`, a command that begins once a storefront (Shopify or Square), a payments connector (PayPal, Square, or Stripe) or a CRM is connected. The paid-spend layer comes from TikTok Ads in `/marketing-monday`, where one of HubSpot, PayPal or Shopify is enough to begin. Two connections are needed, HubSpot together with either Apollo or Clay, before `/grow-pipeline` can begin.